**Reply to a support ticket: "Our encryption key won't attach to the workspace"**

Hi Mei,

Both errors you pasted come from the rules for customer-managed encryption keys (CMEK), the Claude Platform feature that lets your organization supply a key from its own key management service.

Your first workspace returned this message:

```text
CMEK keys can only be attached to workspaces in this organization that have inference data retention enabled.
```

That wording appears when the organization uses legacy zero data retention, shown as Legacy ZDR. A CMEK key needs a workspace that retains data, and this workspace currently doesn't. Switch it to **Standard data retention**, and then attach the key.

You also mentioned that a third workspace shows no **Encryption key** setting at all. The reason is related: the setting exists only on a workspace that retains data. Select **Standard data retention** for that workspace first.

The second error has nothing to do with retention:

```text
This workspace already has a different external key attached.
```

That workspace was given a key earlier, and a workspace's key can't be replaced. To use the other key, create a new workspace for it.

The actions on your side are therefore these:

1. Move the first workspace to **Standard data retention** and attach the key again.
2. Select **Standard data retention** for the third workspace so that it has the **Encryption key** setting.
3. Create a new workspace for the key that the second workspace refused.

If a refusal with other wording turns up and none of these cases describes it, your Anthropic account team is the contact.

Regards,
Platform Operations